While Claude works through a long refactor for Devon, a game studio programmer, four test failures fire within a minute. Nothing seems to happen, and then Claude addresses all four together. Devon wonders whether his forwarder is stalling.

This is the normal delivery behavior of Claude Code channels, MCP servers that push outside events into a session. The feature is in research preview, and Team and Enterprise organizations must explicitly enable it. Channel events queue into the session and are processed in order. When several `notifications/claude/channel` events arrive while Claude is busy, Claude Code delivers them together on the next turn, and Claude handles them as a group. Devon can help Claude distinguish the grouped failures by giving each event a `meta` entry such as `run_id: '1234'`, which shows up as an attribute on that event's `<channel>` tag.